The MagicSchool Connector is an integration listed on the Claude marketplace under the name MagicSchool AI. It lets educators save teaching content from Claude directly into their MagicSchool Resource Library, the place in MagicSchool where the saved materials are kept. Use of the connector depends on the educator's organization, which controls whether it is available and must have enabled it before anything can be saved.